**Q: The package URL for Claude for Foundation Models is already in my `Package.swift`, so I thought setup was finished. A teammate says I skipped a step. Did I?**

Your teammate is probably pointing at the target. Declaring the package is the first part of installing Claude for Foundation Models (the beta Swift package that connects Claude to Apple's Foundation Models framework). You also have to add `ClaudeForFoundationModels` to the dependencies of the target that will use it. After that, bring in both modules, Apple's and Anthropic's, at the top of your Swift source:

```swift
import FoundationModels
import ClaudeForFoundationModels
```

The Anthropic import sits next to Apple's import and does not replace it.